**Briefing: What the Sample 1099 Prep List Leaves to the Accountant**

**Document.** The 1099 prep list is the output of the year-end worked example for tax-season-organizer, a skill in Anthropic's Small Business plugin. It uses sample data for tax year 2024 and carries the label "For review by your accountant · Not tax advice."

**Layout.** A summary of counts opens the list: five 1099-NEC candidates, two missing W-9 forms, two corporation reviews and two PayPal overlaps. A candidates table follows, with columns for payee, total paid, sources, W-9 status and notes. The remaining parts are a missing W-9 action list, a PayPal payment processor note and the accountant's checklist.

**Open question on corporations.** Two sample payees have names that hint at corporate status. "Inc." leads to Spark Digital Inc. being marked likely corp-exempt, and "Solutions" suggests that Apex Web Solutions may be a corporation. Both are kept as candidates for Form 1099-NEC until the accountant confirms the exemption.

**Open question on PayPal.** According to the example's note, PayPal issues its own 1099-K to contractors who receive USD 600 or more in goods & services payments. The accountant decides whether that form covers the reporting obligation or a 1099-NEC is still needed.

**Checklist as delivered.**

```
- [ ] Collect W-9 from Northwind Design (full legal name needed first)
- [ ] Collect W-9 from Bob Nguyen
- [ ] Confirm corporation exemption for Apex Web Solutions
- [ ] Confirm corporation exemption for Spark Digital Inc.
- [ ] Confirm 1099-K overlap handling for Jenna Torres and Northwind Design (PayPal)
- [ ] File 1099-NECs by January 31, 2025
- [ ] File 1096 transmittal with IRS by January 31, 2025
```